Rafael, a plant geneticist, has just opened Claude for the first time with a folder of draft figures and notebook entries beside him. He is about to start pasting things in and see what happens, with no idea yet of what role he wants the AI to play.

The Claude Academy course AI Fluency for Scientists (beta) advises a step before that. Before giving an AI your work, develop a plan for how you will collaborate with it, and decide what data you feel comfortable sharing with it. The course's opening part, "Lay the groundwork", is devoted to this. Rafael would come out of it with an understanding of different approaches for collaborating with AI and with his own rules for what he wants to share.